**List Telemetry Destination Workspaces on Google Cloud (Anthropic managed)**

List Telemetry Destination Workspaces, the endpoint that returns a telemetry destination's workspace list, is reached on Google Cloud (Anthropic managed) at `claude.googleapis.com`. The endpoint path follows the prefix `/v1/projects/$ANTHROPIC_GOOGLE_CLOUD_PROJECT/locations/global/claudeOrganization/invoke`, and the bearer token is an access token printed by gcloud.

```bash
curl https://claude.googleapis.com/v1/projects/$ANTHROPIC_GOOGLE_CLOUD_PROJECT/locations/global/claudeOrganization/invoke/v1/organizations/telemetry_destinations/$DESTINATION_ID/workspaces \
    -H 'anthropic-version: 2026-10-21' \
    -H "Authorization: Bearer $(gcloud auth application-default print-access-token)"
```